`claude mcp login` is particular about where Claude Code's network variables are defined. For this command, put the proxy, CA, and client certificate variables in your shell, in `~/.claude/settings.json`, or in a managed settings file. Project settings and local settings are the wrong place for them. More generally, when you sign in to a remote MCP (Model Context Protocol) server, Claude Code applies those three groups of variables to the sign-in requests that it sends.